Error logs are done and the corrected examples are assembled at a company that manages music festival vendor agreements. In a planning meeting, someone asks whether the next task is simply pasting those examples into the instructions sent to Claude.

If the goal is fine-tuning, it is a different task. The process has four steps: identify errors, curate a dataset, perform fine-tuning, and improve iteratively. This team has finished the first two. In the third, the model is retrained on the curated dataset, and that retraining adjusts its weights and parameters. Claude thereby adapts better to the specific requirements of the legal domain and gets better at summarizing vendor agreements according to the company's own standards.

The retraining has to happen through Amazon Bedrock, currently the only place where fine-tuning Claude is available. Afterward, the fourth step adds new examples wherever summaries still underperform.